For ZFG, an embedded Zoom client is given the value `'www.zoomgov.com'` at initialization, through the string option `webEndpoint`. A custom path for AV libraries goes in another string option, `assetPath`. Changes to the meeting UI are supplied as an object under `customize`. All three are passed to `client.init()` in Zoom Meeting SDK Web Component View, and the partner-built Zoom plugin in Anthropic's knowledge-work-plugins repository classes them as customization options.